**Q: How does a Claude Code plugin command get at the text typed after its name?**

The example-plugin in anthropics/claude-plugins-official does it with the `$ARGUMENTS` placeholder. In `example-command.md`, the placeholder sits in the command's Markdown body, below the frontmatter header, and refers to the arguments the user supplied when invoking the slash command:

```
The user invoked this command with: $ARGUMENTS
```

The same file shows two sample invocations, one passing a single argument and one passing two:

```
/example-command my-argument
/example-command arg1 arg2
```

In these calls the arguments are `my-argument` in the first case, and `arg1` and `arg2` in the second.